**Looking up one RBAC Role by ID in the Claude API**

When the ID of an RBAC Role is already known and only that role is wanted, the Claude API offers a lookup by ID. The caller appends the ID to the `/v1/organizations/rbac_roles` path, in the position marked `{rbac_role_id}`:

```
GET /v1/organizations/rbac_roles/{rbac_role_id}
```

Among the organization endpoints, this lookup is called Get RBAC Role.